**Q: What do I call the folder my WorktreeCreate hook makes? Does Claude Code pass me something to use?**

It does. Besides the common input fields, a WorktreeCreate hook in Claude Code receives `name`, a slug that identifies the new worktree. The user may have specified it, or Claude Code may have generated it, in which case it looks like `bold-oak-a3f2`. A command hook gets the JSON on stdin and can extract the value with `jq -r .name`, then build a directory path from it, such as `$HOME/.claude/worktrees/$NAME`. Here is the input for a worktree named `feature-auth`:

```json
{
  "session_id": "abc123",
  "transcript_path": "/Users/.../.claude/projects/.../00893aaf-19fa-41d2-8238-13269b9b3ca0.jsonl",
  "cwd": "/Users/...",
  "hook_event_name": "WorktreeCreate",
  "name": "feature-auth"
}
```